A verification loop, in which Claude iterates until a runnable check such as a test suite or build passes, is the prerequisite for three things in Claude Code: the `/goal` command, unattended runs, and dynamic workflows. The reason is that, with no such check in place, nothing decides that the agent has finished except the agent itself.